# Reference: The Ploy Plugin's Tools in Claude

Ploy, an AI marketing platform, appears as a plugin in the Claude marketplace with the tagline "Make your website self-optimizing. Grow revenue." Its listing says the platform turns a website into a growth engine, and it names 24 tools. The listing presents them alphabetically and without descriptions. The table below regroups them by the wording of their names, so the groups reflect naming and are not documented categories.

| Naming pattern | Tools |
|---|---|
| Starting and stopping | `ploy_start`, `ploy_stop` |
| Sending, answering and reading | `ploy_send`, `ploy_answer`, `ploy_questions`, `ploy_read`, `ploy_mark_read` |
| Other action words | `ploy_get`, `ploy_list`, `ploy_update`, `ploy_delete`, `ploy_recover`, `ploy_upload` |
| Sites | `ploy_sites`, `ploy_site_status`, `ploy_site_publish`, `ploy_site_publish_status` |
| Visitors and forms | `ploy_visitors`, `ploy_form_submissions` |
| Artifacts | `ploy_artifact`, `ploy_artifacts` |
| Documents | `ploy_document`, `ploy_documents` |
| Different prefix | `ploydb_column` |

## Details that are easy to confuse

- Twenty-three of the Ploy tool names begin with `ploy_`. The exception is `ploydb_column`, which begins with `ploydb_`.
- Two names exist in both a singular and a plural form: `ploy_artifact` with `ploy_artifacts`, and `ploy_document` with `ploy_documents`.
- Two names end in `status` and are separate tools: `ploy_site_status` and `ploy_site_publish_status`.
- The names `ploy_read` and `ploy_mark_read` also belong to two distinct tools.